**`UntitledMultiSelectEnumSchema`**

`UntitledMultiSelectEnumSchema` is the definition for multiple-choice enums without display titles in the meta-schema proposed by SEP-1330, the Model Context Protocol (MCP) proposal created 2025-08-11. Its required properties are `type`, fixed to `"array"`, and `items`. Optional properties are `title`, `description`, `minItems` and `maxItems`. The two limits set how few and how many entries a user may choose, and each is defined this way:

```json
"minItems": {
  "type": "number",
  "minimum": 0
},
"maxItems": {
  "type": "number",
  "minimum": 0
}
```

The definition sets `additionalProperties: false`. SEP-1330 records the accepted design, and the current MCP specification is authoritative.